An IT administrator named Kofi has been asked to look at a request from the people team, who want their performance records available inside Claude. His first question is simple: once that information shows up in an AI conversation, what decides who can see what?

The Lattice plugin's listing on the Claude marketplace gives a one-sentence answer about Lattice MCP, the connection that carries Lattice's performance-management context into Claude: "It brings Lattice data into the flow of work, grounded in the same permissions customers already trust." Two claims sit in that sentence. The data comes to where people are working, which here is the Claude conversation. And the access rests on the same permissions that customers already rely on. Kofi can record this in his notes as the listing's statement about how Lattice MCP treats permissions.